A university's head of security wants Claude's help with detection engineering and malware analysis, and asks what the sign-up involves before setting aside an afternoon for it. That work fits Defense Access, the tier of Anthropic's Cyber Verification Program (CVP) that is open to organizations and individuals on Pro, Max, Ultra, Team, Enterprise, and the API. A Defense Access applicant completes identity verification (business verification for an organization such as the university), describes the security work, and accepts the terms. The organization also attests to required security controls, namely multi-factor authentication and API keys replaced at least every seven days, with stricter requirements starting February 28, 2027. The description is worth drafting ahead of time. Every CVP application, whatever the tier, explains what the team does and how it will use Claude.